The integration test for a furniture retailer's review-sorting service keeps failing on one assertion. It submits a small set of requests for background processing, stops them, and expects the status to read as finished straight away.

That expectation doesn't match how the Message Batches API answers a cancel call. This part of the Claude API runs Messages API requests asynchronously, and in the Claude Java SDK the `MessageBatch` returned by `cancel` carries the status `canceling`:

```java
MessageBatch canceled = client.messages().batches().cancel(batch.id());
System.out.println(canceled.processingStatus()); // canceling
```

The test should therefore expect `canceling` from this object, not `MessageBatch.ProcessingStatus.ENDED`. One more detail affects the assertion: `processingStatus()` returns a class, not a Java enum, so comparisons use `equals`. To see the batch's status later, the test calls `client.messages().batches().retrieve(batch.id())`.